**What does `anthropic-ratelimit-tokens-remaining` measure when there's no "input" or "output" in the name?**

*I've always read it as our organization's total, but the values changed after we exceeded a workspace limit.*

The meaning depends on which limit is in play. The Claude API's `anthropic-ratelimit-tokens-limit`, `anthropic-ratelimit-tokens-remaining` and `anthropic-ratelimit-tokens-reset` headers report whichever limit currently in effect is the most restrictive. If you have exceeded the workspace per-minute token limit, for instance, they carry that workspace limit's values, which fits what you saw.

When workspace limits do not apply, the headers return the total tokens remaining, with total meaning input tokens plus output tokens. To find out which workspace a given request counted against, check the `anthropic-workspace-id` header on the response.